**Handover note: our Microsoft Foundry app and the planned Managed Agents work**

To the engineer taking over the support assistant:

The assistant calls Claude through Microsoft Foundry and uses only the Messages API. We trace those requests with OpenTelemetry, the vendor-neutral standard whose traces (one per request, built from steps called spans) feed our latency and token charts. Microsoft Foundry lists OpenTelemetry as available for the Messages API on all models, so a future model swap does not threaten those charts.

The roadmap item to watch is the proposal to rebuild ticket triage on Managed Agents. The product team wants each session traced, with spans such as `anthropic.session.turn` for agent turns. Managed Agents is not among the APIs that have OpenTelemetry support listed on Microsoft Foundry, so please do not promise session traces there.

Microsoft Foundry shares that position with three other platforms. Amazon Bedrock, Amazon Bedrock (bedrock-runtime), and Claude Models on Google Cloud (Google managed) also show a Messages API entry for OpenTelemetry and no Managed Agents entry. Moving triage to any of those three would leave us with the same gap.

The candidates that do list OpenTelemetry for Managed Agents number exactly three:

1. The Claude API
2. Claude Platform on AWS
3. Claude Models on Google Cloud (Anthropic managed)

On each of them the Managed Agents support extends to all models, so you can settle the platform first and pick the triage model afterward without rechecking tracing support.